Skills and plugins that developers enable on claude.ai get downloaded into their Claude Code terminal sessions, and an administrator has two ways to halt that. Switching off the organization's **Plugins and skills** setting on claude.ai ends syncing for both kinds; Claude Code v2.1.273 or later then deletes the previously synced items too. To leave that setting on and block just one kind in the terminal, put `false` in managed settings for `syncClaudeAiPlugins` (plugins) or `syncClaudeAiSkills` (skills).

```json
{
  "syncClaudeAiPlugins": false
}
```